**Q: Python, streaming, refusal fallback, conversation state: one snippet with all four, please. Also, where do I read the model name?**

Open the state and the stream in a single `with` statement, print from `stream.text_stream`, then call `stream.get_final_message()` and read `response.model`. This uses client-side fallback, the beta Claude SDK middleware that retries a refused request on your listed models. `BetaFallbackState` remembers which model took over, and you need one per conversation.

```python
from anthropic import Anthropic, BetaFallbackState, BetaRefusalFallbackMiddleware

client = Anthropic(
    middleware=[BetaRefusalFallbackMiddleware([{"model": "claude-opus-4-8"}])],
)
state = BetaFallbackState()

with (
    state,
    client.beta.messages.stream(
        model="claude-opus-5-5",
        max_tokens=1024,
        messages=[{"role": "user", "content": "How do I prevent buffer overflows in C?"}],
    ) as stream,
):
    for text in stream.text_stream:
        print(text, end="", flush=True)
    response = stream.get_final_message()
print("\nServed by", response.model)
```

The final message names the model that served the answer. Check its stop reason too, because some refusals aren't retried in a stream.